While cleaning a survey dataset with Claude Code, a research assistant named Wei read that Claude had saved a helper script "to the scratchpad". Nothing new showed up in her repository, and she had not been asked to approve the write.

The scratchpad is a per-session directory that Claude Code gives Claude for temporary files: intermediate results, helper scripts, and drafts that don't belong in the project. Claude uses it instead of `/tmp`, and it can create, edit and read files there without a permission prompt. That explains both the clean repository and the missing prompt.

A session has a scratchpad only when you're signed in with a claude.ai account rather than an API key, the session uses the Anthropic API, and `enableArtifact` isn't set to `false`. If Wei wants the script for later, she asks Claude to move it into her project.